A sales rep at a software reseller is about to let automated helpers read her inbox and update her CRM, and she wonders where the logins should be kept. Shahboz Ibragimov, a business development representative on Anthropic's Japan team, described his own answer on October 16, 2026. His fleet of agents, called the Nakama ("the crew"), runs on Claude Managed Agents, Anthropic's managed agent infrastructure on the Claude Platform, then in beta. Those agents have access to his email and the team's Salesforce records. Because that access covers customer conversations and company records, he wanted it under control. The credentials therefore live in managed vaults, the Claude Managed Agents feature that protects the credentials agents use to log in to outside services.